After a tracing export went quiet overnight, a site reliability engineer wants to write a check that reports why it was turned off, and she is looking for a text message or code to print. She uses the Anthropic Terraform provider's `anthropic_telemetry_destination` data source, which describes an OpenTelemetry destination.

Its read-only `state` attribute says whether the destination receives deliveries and has two nested attributes, `disabled` and `enabled`. Under `state.disabled`, the `reason` attribute says whether a caller or the API disabled the destination and, when the API did, why. Four reasons are named: `state.disabled.reason.caller`, `state.disabled.reason.invalid_address`, `state.disabled.reason.redirect` and `state.disabled.reason.sustained_failure`.

The schema lists no fields under any of these four, and none under `state.enabled`. For a written description of the most recent failed delivery, she can read the String `delivery_health.traces.last_error`.